"Apply this formatting to every section, not just the first one" is a sentence whose job is to say how far a rule reaches. Imagine a prompt that describes formatting for only the opening part of a report. Without a statement of scope, the other parts are not silently covered by that rule. Wording like this matters for Claude Opus 4.8, whose literal reading of prompts keeps it from extending an instruction about one item to other items.